**Session went idle at the budget, but the run never ended**

*I assumed an open workflow run always holds the session in `running`. Mine went idle with `budget_reached`, and I have no `workflow_run.status_ended`. How is that possible?*

A running run is expected to hold the session in `running`, and a paused one doesn't. In Claude Managed Agents (beta), a workflow run, the server's background execution of a program that the agent wrote, can be paused while it remains open. The session can then go idle. Reaching the budget is one example: the idle event carries the stop reason `budget_reached`.

Treat the work as unfinished until the run ends and sends `workflow_run.status_ended`. Raising or removing the budget resumes the runs that the budget paused, unless an interrupt also paused them.